**To be thorough, I plan to work through both certificate procedures after correcting our tunnel domain. Good idea? And how do I know that it worked?**

Don't do both. When you deploy a corrected domain or ID on a Claude Enterprise MCP tunnel, follow only the steps for the kind of server certificate that your install has. One set covers a certificate that you supplied, where the setup component doesn't run. The other covers a certificate that setup issues, where you remove the stored domain and rerun setup.

The check afterward is the same for both: test the tunnel with a tool call. Setup can't check the domain itself, so don't skip that test.

A research preview tunnel in claude.ai needs release 3.0.0 or later for these steps.